A 50% cut in onboarding and training time for partner food banks followed Mid-Ohio Food Collective's adoption of Claude, Anthropic's case study reports. Fitting the software to each state's rules used to be a months-long manual job and has shrunk to days, which accounts for the drop. At the time of the case study, 22 food banks were on the platform and several more were being brought aboard. The platform in question is FreshTrak.